**How Asset Balances - Archives gets its historical data**

Asset Balances - Archives, a TRES Finance report, builds its history from actual commit snapshots. It therefore requires that a commit was completed at or near the target date. That sets it apart from Asset Balances exported with Time Capsule enabled, which reconstructs past balances. The catalog in the tres-report-advisor skill (TRES Finance plugin for Claude Code) calls Archives best when the exact data that was collected is needed rather than a reconstruction. Listed uses include audit evidence when commit-based snapshots are required and balance trend analysis across all commit dates.